**Why Enterprise users stayed on Opus 5.5 until January 5, 2027**

Until January 5, 2027, the Claude Code default on Enterprise plans was set to remain Opus 5.5, according to the 2.1.354 release notes of December 21, 2026. Enterprise organizations did not get the newer models automatically at that release; an admin had to turn them on. Once the admin did, `opus`, `sonnet` and any saved 5.5 picks switched over to the two new models, Claude Opus 5.6 and Claude Sonnet 5.6.